**How do I sign in from my laptop to read Safety Case messages, and will it affect my other work?**

I'm an org admin on Claude Platform and just want to look at a few flagged messages by hand.

**Answer:** Sign in with the CLI and ask for the `flagged_messages:read` scope:

```bash
ant auth login --profile flagged-messages --scope flagged_messages:read
```

You then have an access token for reading flagged messages through the Safety Cases API (beta, part of the Compliance API). The admin role in your Claude Console organization is required.

It will affect other work. After the sign-in, `flagged-messages` is the active profile for all clients on that computer, not only for the terminal you used. The token in that profile can do nothing except read flagged messages, so any other request sent with it fails.